OAuth is the authentication method for Claude's Databricks connectors on Claude.ai and Claude Desktop. These connectors link Claude to servers in a Databricks workspace, namely the Functions Server, the AI Search Server and the Genie Agent Server, each added separately. Technical details of the connectors are covered in Databricks's own MCP Server Documentation.